# Questions and Answers: Adding and Listing Items in a Claude Tag Bundle

These answers concern the Anthropic Python SDK, where Claude Tag bundle methods are in beta.

**Where do the parts of a bundle live in the client?**
They sit under `client.beta.organization.claude_tag.bundles`, which carries `plugins`, `repositories`, `credentials`, `domains` and `targets`. All five send their requests to paths below `/v1/organizations/claude_tag/bundles/{bundle_id}/`.

**Which call adds a credential to a bundle?**
Use `credentials.create(bundle_id, **params)`. It makes a POST request to `/v1/organizations/claude_tag/bundles/{bundle_id}/credentials`, and the response is a `BetaClaudeTagBundleCredential`. Beyond `create`, the `credentials` resource provides `retrieve`, `update`, `list` and `delete`.

**And a target?**
The shape is the same. `targets.create(bundle_id, **params)` returns a `BetaClaudeTagBundleTarget` after a POST to `/v1/organizations/claude_tag/bundles/{bundle_id}/targets`.

**How can a script see the credentials, domains and targets that a bundle already has?**
Each of those three has `list(bundle_id, **params)`, which sends GET to its collection path, such as `/v1/organizations/claude_tag/bundles/{bundle_id}/credentials`.

```python
def inventory(client, bundle_id):
    bundles = client.beta.organization.claude_tag.bundles
    return {
        "credentials": bundles.credentials.list(bundle_id),
        "domains": bundles.domains.list(bundle_id),
        "targets": bundles.targets.list(bundle_id),
    }
```

**Does `list` return a plain Python list?**
No. The result is cursor-paginated and has the type `SyncPageCursor`, parameterized by the item. In the function above, the three values are a `SyncPageCursor[BetaClaudeTagBundleCredential]`, a `SyncPageCursor[BetaClaudeTagBundleDomain]` and a `SyncPageCursor[BetaClaudeTagBundleTarget]`.

**Do `create` and `list` share a URL?**
For a given collection they do, and the HTTP method tells them apart. On `/v1/organizations/claude_tag/bundles/{bundle_id}/targets`, for example, POST creates a target and GET lists the targets.